Shortly before a client demo, a technical artist at a design agency finds that the Zoom video feature in her Unity showroom app is misbehaving. She has little time and wants a quick list of things to check.

The `zoom-video-sdk-unity` skill, which belongs to the partner-built Zoom plugin in the anthropics/knowledge-work-plugins repository, has an "Operations" heading with a single entry: `RUNBOOK.md`, described as a "5-minute preflight and debugging checklist." That description fits her case twice over, since the file is meant for preflight checks and also for debugging. The link is relative, so she finds `RUNBOOK.md` next to the skill's `SKILL.md` in `partner-built/zoom-plugin/skills/video-sdk/unity/`. The runbook is listed separately from `troubleshooting/common-issues.md`, which closes the skill's "Start Here" reading path.